`ZOOM_ACCOUNT_ID` is the `.env` key that the Zoom plugin's environment variables hub assigns to Server-to-Server OAuth flows. The hub is a cross-product reference file in the Zoom plugin for Claude, kept in the partner-built folder of anthropics/knowledge-work-plugins. For the value of this variable, it points to Zoom Marketplace -> Server-to-Server OAuth app credentials.